`initializeShareCapture(IMeetingService* meetingService)` is the setup function in the screen share raw data capture example for the Zoom Meeting SDK on Windows. The example ships in the partner-built Zoom plugin in Anthropic's knowledge-work-plugins repository. The function stores an `IMeetingShareController` from `GetMeetingShareController()` and an `IMeetingRecordingController` from `GetMeetingRecordingController()` in globals. If either pointer is null, it prints an error and returns. Otherwise it creates a `ZoomSDKShareRendererDelegate`, the example's class that receives share frames.

```cpp
void initializeShareCapture(IMeetingService* meetingService) {
    g_shareController = meetingService->GetMeetingShareController();
    g_recordController = meetingService->GetMeetingRecordingController();

    if (!g_shareController || !g_recordController) {
        std::cerr << "Failed to get controllers" << std::endl;
        return;
    }

    g_shareDelegate = new ZoomSDKShareRendererDelegate();
    std::cout << "Share capture initialized" << std::endl;
}
```